For his first test of a new chat app, Kenji picked what he thought was the easiest possible request: "set a reminder for 24 hours from now." His app uses Claude through Google Cloud's Vertex AI with no tools attached, and the request went nowhere.

The Claude Academy course "Claude with Google Cloud's Vertex AI" uses this very request to show two separate gaps. First, Claude cannot tell what "24 hours from now" means without knowing the current time, and without a tool it might know the date but not the exact time. Second, even if Claude calculated the right date, it has no way to create the reminder. The course closes both gaps with custom tools, which are abilities that a developer builds for Claude to call. Kenji needs tools that get the current date and time, add a duration to it, and set the reminder.